**Which terms apply if I list something in the Claude directory?**

Two documents apply to every listing in Anthropic's directory, the catalog of plugins and connectors that people browse inside Claude: the Anthropic Software Directory Terms and the Software Directory Policy. They cover both kinds of listing, so it makes no difference whether you submit a plugin bundle from a GitHub repository or an MCP connector by its server URL. You can read them here:

- Anthropic Software Directory Terms: https://support.claude.com/en/articles/13145338-anthropic-software-directory-terms
- Software Directory Policy: https://support.claude.com/en/articles/13145358-anthropic-software-directory-policy